A recruiting platform retired an old candidate-sourcing agent. The weekly job that used it went quiet, and the developer searched the failure history for an explanation and found nothing.

No record is expected here. In Claude Managed Agents (beta, header `managed-agents-2026-04-01`), a scheduled deployment creates sessions for its agent on a cron schedule, and removing that agent ends the deployment. The timing depends on how the agent was removed:

- **Agent archived:** the deployment is archived automatically, in the same operation.
- **Agent deleted:** the next scheduled trigger detects the missing agent and archives the deployment at that point.

In both cases no deployment run is recorded and no further sessions are created. Archiving is terminal, so the deployment can no longer be modified and cannot be pointed at a replacement agent. The recruiting team needs a new deployment for its new agent, created with `client.beta.deployments.create` in the Python SDK.